**Q: I'm fairly new to Claude Code. A teammate said auto mode's classifier can run "on the server." How can I tell whether mine does?**

Type `/status` in your session and look for the row labeled `Auto mode server`. It shows whether this session's auto mode classifier runs on the server. Claude Code 2.1.278 (September 19, 2026) added the row, so if you don't see it, run `claude --version` to check your installed version.

The answer affects billing. The same release made the server-side classifier the default for Claude API and Enterprise users and on Bedrock, Vertex, Foundry and gateways, and that classifier does not charge for classifier overhead.